An engineer is building an internal release assistant that runs shell commands, edits config files and remembers earlier decisions. She started hand-writing schemas for "run command" and "edit file", with everything meant to execute on her build machine.

The Claude API offers client tools for this: Anthropic defines the schema, and her application executes the calls. These client tool types need no beta header:

- Memory: `memory_20250818`
- Bash: `bash_20250124`
- Text editor: `text_editor_20250728`, `text_editor_20250124`
- Computer use: `computer_toolset_20260801`
- Browser use: `browser_toolset_20260801`
- Wait: `wait_20261101`, which is part of async tools

For her assistant, bash, text editor and memory replace the home-made schemas. She lists them in the request's `tools` array and writes the code that runs each call. Model support varies by tool and version, so she checks each one against the model she targets.